**Where an ended Message Batch pointed for its results**

An ID starting with `msgbatch_` identified the batch in the Claude Cookbook's Message Batches API run of October 8, 2024, which used the Anthropic Python SDK's `client.beta` methods. The full ID was `msgbatch_01GgqTz9XzriGNHzTSGZsJJ8`. Once that batch had ended, its object contained an address built from the ID, shaped as `https://api.anthropic.com/v1/messages/batches/{batch_id}/results`. The field that held this address was `results_url`.

```text
results_url='https://api.anthropic.com/v1/messages/batches/msgbatch_01GgqTz9XzriGNHzTSGZsJJ8/results'
```